Marisol runs a small translation agency and wants to know which model and settings give her the best quality for the money. She already has a test suite that scores model outputs, and she is ready to run it across every configuration she can think of.

Anthropic's eval-audit-and-sweep skill puts a step before that. The skill lives in the `rightmodel` folder of the anthropics/cwc-workshops GitHub repository, among materials for the "Picking the Right Model" workshop at Code with Claude, which are not maintained and not accepting contributions. Its Phase 1 is an eval health audit, described in `references/audit.md`. An eval is a suite of tasks that scores a model, and a sweep runs it across models and inference parameters. The audit comes first because a broken eval produces confident-looking numbers that point in the wrong direction, and a sweep over it just multiplies the misdirection.